A news editor works to deadlines that may fall at the busiest hours of the day, and he wants a plan that favors him when demand peaks. Anthropic's pricing page calls this priority access at high traffic times. Claude's Max, Ultra and Team plans include it, as do Enterprise (self-serve) and Enterprise (sales-assisted). Free and Pro do not.

He also checks a separate row, usage credits, because the two rows cover different plans. Usage credits are available on Pro, Max, Ultra and Team. Free doesn't offer them, and both Enterprise plans list them as n/a, not applicable. Pro therefore gives him usage credits without priority access, while Enterprise gives priority access with usage credits not applicable. The plans with both are Max, Ultra and Team.